**The `args` hook field (exec form) in Claude Code**

`args` is a hook field that Claude Code 2.1.139 introduced on May 11, 2026. Its type was an array of strings:

```
args: string[]
```

A hook written this way used what is called exec form: Claude Code spawned the hook's command directly, with no shell in between. Because no shell was involved, path placeholders never needed quoting.